**Setting up two things: a dashboard that displays our Claude IP allowlist and a scheduled job that edits it. One shared key for both?**

Give them different access. With the Admin API's IP allowlist endpoints (beta, `admin-ip-allowlist-2026-10-22`), a Claude Enterprise tool that only reads, like your dashboard, should get the `read:ip_allowlist` scope and nothing that writes.

In a Claude Console organization, the editing job may not need a stored key at all. If the platform it runs on has an identity provider, the job can use a short-lived token through WIF instead.

Any key you do keep belongs in a secrets manager and should be deleted once it falls out of use. Include older Console Admin API keys in that cleanup, even ones created before you started using this API.